Starting on a new repository, Dev wants the same formatting plugin he uses elsewhere, so he runs the install again in Claude Code:

```text
/plugin install <name>@<marketplace>
```

Claude Code refuses with `Plugin '<name>@<marketplace>' is already installed globally`. Had he typed the name without `@<marketplace>`, the message would omit the word `globally`.

The refusal appears when a plugin is already installed at user scope or by managed settings. Such a plugin is available in every project, including the new repository, so there is nothing to add. If Dev's real aim is to switch the plugin on or off, configure it, or change its scope, he opens `/plugin` and goes to **Installed**. A plugin installed only at project or local scope doesn't produce this message.